Working with datasets and evaluations from a coding assistant is covered by a group of named tools. For datasets there are `create_dataset` and `add_dataset_rows`; for creating evals, `create_eval` and `create_eval_suite`; for runs, `compare_eval_runs` and `delete_eval_runs`; for labels, `export_eval_labels` and `clear_eval_label`; and `delete_eval` for removal. All nine belong to the MCP server that Raindrop lists in the Claude marketplace.